To find out which kind of error a Claude API call produced in TypeScript, check the class of the error object and leave its message string out of the decision. Searching `error.message` for particular words is the approach to avoid; the message can still be logged once the kind is known. The `@anthropic-ai/sdk` package supplies typed exception classes for this job, used with `instanceof`:

```typescript
if (error instanceof Anthropic.BadRequestError) {
  console.error("Bad request:", error.message); // logged, never matched
}
```